A staffing lead named Graham is hiring account executives all year. Each new finalist means pointing Claude at the same letter template again and re-explaining how his company likes to sound in candidate emails.

For someone who runs offers regularly in Claude Cowork, the fix is a project. Graham creates one from the role's offers folder, which is the folder on his machine that holds files such as the offer letter template, the comp approval, and the benefits one-pager, and which he has given Claude access to in the Claude desktop app. A path like `Hiring / Senior-PM-Growth / offers` is an example of such a folder.

Once the project is built from that folder, his templates and tone stay attached to it. The project step is aimed at repeat use, which describes Graham's steady stream of offers for one role.